`role` on a Claude Enterprise invite accepts exactly two values, `user` and `managed`, and the choice affects which scopes the Enterprise Admin API key needs for `POST /v1/organizations/invites`. With `role: "user"` and no groups, `write:members` is enough. With `role: "managed"`, the key must hold `write:rbac_groups` in addition. That second scope is also required whenever `rbac_group_ids`, the optional list of groups to assign on acceptance, contains at least one ID, whichever role the invite names.